A caller on a voice line hears silence until the agent starts responding, so the slow end of the wait for a first token matters most: p90 TTFT, the 90th-percentile time to first token. A chat user expects a complete result and accepts a longer session for a hard case, so the median time to the full response fits better: p50 TTLT, time to last token. One wrong answer in twenty is tolerated in either product, which means 95% accuracy or better. Acme, the fictional insurer in the Claude Cookbook's Claude API latency guide, sets its example targets this way.